Reading through a log of browser actions after a run went sideways, a support engineer named Felix sees a key press he did not expect. Before debugging further he wants to know where the request came from: did the model ask for it itself, or did something else issue it for the model?

The browser tool use blocks in the Claude Messages API record this. Each one, including `BrowserKeyToolUseBlock`, `BrowserHoverToolUseBlock`, `BrowserHoldKeyToolUseBlock` and `BrowserJavaScriptExecToolUseBlock`, has a `caller` field of type `ToolUseCaller`. It identifies the party that invoked the tool call, and there are two possibilities: the model acting directly, or a server tool acting on the model's behalf. Felix reads `caller` on the block with `name: "key"` to tell which of the two produced the press.